**I'm running Claude Code locally in the desktop app and kicked off a big export through one of my claude.ai connectors. A colleague says these jobs sometimes stop to ask for input. Where would I even see that?**

You'll see it on a card. Your export is an MCP task, a long job that the connector's MCP server runs on its own side. When a claude.ai connector's task asks a question in a local desktop app session, a card appears and you answer there. If that session can't show the question at all, the desktop app asks the connector's server to cancel the task. Connector tasks in the desktop app require Claude Code v2.1.331 or later, a session that fetches feature flags, and Claude Desktop v18.57950.2 or later.